Some settings must be repeated, unchanged, on each turn of a Claude API message thread (beta), unlike `system` and `tools`, which are sent once. Whatever the create request used for `model`, `thinking`, `tool_choice`, `output_config` and `context_management` goes out again on every continue request. The same holds for the top-level `cache_control`, the `skills` in `container`, the betas listed in the `anthropic-beta` header, and `mcp_servers`, where only each server's authorization token is exempt. These are the thread's fixed fields.